**How to work through a Zoom meeting build with `/build-zoom-meeting-app`**

`/build-zoom-meeting-app` is a slash workflow in the partner-built Zoom plugin for Claude, found in the anthropics/knowledge-work-plugins repository on GitHub. It gives Claude five steps to follow, in order, when a user wants an embedded meeting experience or a meeting lifecycle implementation.

1. **Establish what kind of session is wanted.** Claude first confirms whether the user is after a Zoom meeting or a custom video session.
2. **Choose the SDK.** If the user needs actual Zoom meetings, Claude routes the work to Zoom's Meeting SDK.
3. **Gather platform material.** With the route settled, Claude pulls in the references relevant to the platform in question.
4. **Consider the REST API.** Claude adds Zoom's REST API only for one of three purposes: meeting creation, resource management or reporting.
5. **Consider webhooks and RTMS.** These two Zoom components come last, and Claude adds either one only when the use case explicitly needs it.

The first three steps set the direction of the build, while the last two are conditional additions. An app that must create its own meetings meets the condition in step 4, because meeting creation is one of the three named purposes. An app that has no need to create meetings, manage resources or produce reports does not meet it, and the REST API stays out. Step 5 works the same way: without an explicit need, neither webhooks nor RTMS enter the design.

The skill keeps a primary reference for each component that these steps may call on, listed as `meeting-sdk`, `rest-api`, `webhooks`, `rtms` and `video-sdk`.